Routine questions are getting long reasoning in a Claude API app that uses adaptive thinking, where Claude chooses its reasoning depth per request. The developer could rewrite the prompt or adjust a setting. Prompt results hinge on precise phrasing, while the setting comes in calibrated levels, so the setting should be changed first. That control is effort. Prompt guidance is for cases where the chosen effort level still yields too little or too much thinking.